**Reference: Eligibility Thresholds in the clinical-trial-protocol Skill**

The clinical-trial-protocol skill in Anthropic's anthropics/healthcare repository supplies some eligibility numbers to Claude and leaves others for the draft protocol to define. All of them belong to Section 5, Study Population, which is written in Step 2.

**Laboratory values.** For organ function, Claude either lists specific values or writes "Adequate organ function as defined in Table X". In complex cases it generates a 15-parameter table titled "Laboratory Values for Inclusion". ULN means upper limit of normal.

| System | Parameter | Threshold |
|---|---|---|
| Hematological | ANC (absolute neutrophil count) | ≥1.5 × 10^9/L |
| Hematological | Platelets | ≥100 × 10^9/L |
| Hematological | Hemoglobin | ≥9 g/dL |
| Renal | Creatinine clearance (Cockcroft-Gault) | ≥50 mL/min |
| Renal (alternative) | Serum creatinine | ≤1.5 × ULN |
| Hepatic | Total bilirubin | ≤1.5 × ULN |
| Hepatic | AST/ALT | ≤2.5 × ULN, or ≤5 × ULN if liver metastases |
| Coagulation | INR | ≤1.5 |
| Coagulation | aPTT | ≤1.5 × ULN |

Other organ-specific parameters are added as relevant.

**Numbers offered as examples.** The age criterion is illustrated by "Age ≥18 years and ≤75 years" and must explain its limits. Performance status needs a scale and cutoff, such as "ECOG Performance Status 0-1" or "Karnofsky Performance Status ≥70%". A minimum life expectancy is included only if applicable, with ≥6 months per investigator judgment as the sample.

**Exclusions without a supplied number.** Uncontrolled hypertension is excluded, and the protocol has to define the threshold. The other cardiovascular exclusions are recent myocardial infarction (MI), unstable angina or bypass surgery (CABG), and significant arrhythmia or QTc prolongation. Intervention contraindications are described by type: hypersensitivity or allergy, prior severe reaction, conditions precluding safe administration, anatomical contraindications for devices, and class-specific ones for drugs, such as autoimmune disease for immunotherapy.

These values feed a preliminary draft that has no FDA or IRB approval.